After reading about prompt injection, the developer of a wedding-invitation designer on the Claude API began routing every file through fake tool calls, including the couple's own wording preferences and the company's private print-specification rules.

Neither file needs that treatment. The restriction to `tool_result` blocks covers only instruction files or stored memory that other people can edit and that the user would not expect Claude to trust. The couple uploaded their preferences so that Claude would follow them, and a file the user expects Claude to follow can go in a user message. The print rules are controlled solely by the developer, so they can go in a system message, which Claude follows as the developer's own instruction.

A guest-editable suggestions list would be different. If the couple wouldn't expect Claude to trust it, that list goes only in a `tool_result` block, starting with its first version.